A user who starts an iterative loop in Claude Code can cap how many rounds it runs, give a text that signals completion, do both, or do neither. The cap is written `--max-iterations N` and the signal is written `--completion-promise TEXT`; each one is optional and comes after the task prompt. An invocation with just a completion text looks like this:

```bash
/ralph-loop "Your task description" --completion-promise "DONE"
```

These options belong to the Ralph Loop plugin's `/ralph-loop` command, whose full form is `PROMPT [--max-iterations N] [--completion-promise TEXT]`.